An upgrade to `anthropic` 2.x, the second major version of the Claude API's Python SDK, counts as an API version migration, because 2.x sends API version `2026-10-21` where 1.x sends `2023-06-01`. It is handled apart from the SDK upgrade that takes a project from 0.x to 1.x, which stops at 1.x. If the project's owners decide to remain on 1.x, the 0.x to 1.x path is the one that applies to them.